**Incident notes: three defects in an internal Claude cost dashboard**

A platform team's dashboard shows cost per project, using the beta project reports in Claude's usage and cost analytics API (header `analytics-usage-cost-2026-08-24`). It ran on a parent organization's key, which reports across child organizations. Users filed three bugs.

**Bug 1: Labels showed IDs and no names.** The lookup job called Get Project Usage and Get Chat Project Usage with the parent's key, which can't call either. The job now loops over the child organizations and fetches names with each one's Analytics API key.

**Bug 2: A project's cost looked too low after an upgrade.** The saved filter was `claude_project_ids[]=claude_proj_...`. The project was a classic project, the kind that bundles chats, and it had been upgraded. An upgrade creates a project with its own `chan_` ID and leaves the classic project's `claude_proj_` ID in place, so reports can list the project under both. The filter now has one entry for each:

```
claude_project_ids[]=claude_proj_...&claude_project_ids[]=chan_...
```

**Bug 3: Project totals didn't add up to overall cost.** The code dropped rows with no project. Those rows hold real usage that had no project when it occurred. One origin is certain sessions, for example a Cowork session started on claude.ai, or a chat in Chat and Cowork unified (Cowork's features brought into claude.ai chat). Another is usage from before a session was added to a project. The dashboard now shows these rows as their own line. The team first suspected that usage was leaking out of named projects, but usage that is assigned to a project when it occurs stays in that project.

One open item: unassigned usage from before December 15, 2026 (UTC) can still move if a past month's split by project is calculated again, so figures cached for those months may change.